Recurring internal syncs, one-on-ones with colleagues and internal-only meetings have no place in a briefing about external calls, so they are filtered out of the calendar results. What stays is any meeting with attendees from outside the organization, recorded with its company, date, time, and external attendees' names and emails. The meetings come from the `~~calendar` connector and cover the next 7 days or a user-specified range. This is how the weekly-prep-brief skill in the Common Room plugin instructs Claude to collect meetings if a calendar is connected.